**Q: Each flagged NDA issue in the commercial-legal plugin gets a single severity rating, doesn't it?**

It gets two. The nda-review skill in Anthropic's commercial-legal plugin (claude-for-legal repository) rates every flagged item in a YELLOW triage and every critical issue in a RED triage on two separate four-level scales, Legal risk and Business friction. The template line is:

```markdown
**Legal risk:** [🔴/🟠/🟡/🟢] | **Business friction:** [🔴 Blocks deals / 🟠 Slows deals / 🟡 Confuses customers / 🟢 Invisible]
```

Legal risk runs 🔴, 🟠, 🟡, 🟢. Business friction labels its levels: 🔴 means the issue blocks deals, 🟠 slows deals, 🟡 confuses customers, and 🟢 is invisible.